Two engineers share the update of a tool-rental shop's reservations agent, and they disagree about scope: one wants to apply only the notes that carry their version number, and the other wants to apply every note there is. For self-hosted Claude Managed Agents, neither reading is right. Anthropic's upgrade guide groups the release-specific changes into "From" sections. An operator moving to 0.20.0 begins at the first "From" section, works through them in order, and stops once the section for the installed release is done.

Timing and location follow a default as well. Unless an item says otherwise, each change is made ahead of the maintenance window, and only in the new release's files. The running deployment's files stay untouched, because the old release doesn't start when it is given a setting that it doesn't support.